Recounting prompt tokens is a required step when moving from Claude Opus 4.6 or earlier to Claude Fable 5.2, because the same text can take more tokens. After the recount, revisit any compaction triggers and `max_tokens`, which is `maxTokens` in the Java and PHP SDKs and `MaxTokens` in C# and Go. Messages API requests that include images need attention as well: budget for their higher resolution and token cost, and update any code that rescales coordinates.